Chris Olah, one of Anthropic's co-founders, says that generative AI systems like Claude are grown more than they are built. Researchers set the conditions to direct growth, but the exact structure or capabilities that emerge aren't always predictable. Anthropic's April 2026 article on agent harness design cited this view to frame a challenge. Agent harnesses, the software scaffolding around a model, encode assumptions about what Claude can't do on its own. The article argued that those assumptions grow stale, and should be tested, as Claude gets more capable.